**Q: I set a tracer provider in my Go app, and I assumed OpenTelemetry forwards trace context on outgoing requests automatically. But the Claude API's spans never join my trace. Is the Anthropic Go SDK broken?**

That assumption doesn't hold in Go. OpenTelemetry for Go has no propagator registered by default. A propagator is the component that writes trace context into request headers. With none set, the Anthropic Go SDK sends its requests without a `traceparent` header, and Claude API spans have no way to join your trace. Register one next to your tracer provider:

```go
otel.SetTracerProvider(provider)
otel.SetTextMapPropagator(propagation.TraceContext{})

client := anthropic.NewClient()
```

The `propagation` package comes from `go.opentelemetry.io/otel/propagation`.